A developer named Kofi is writing a small script that prints a digest after each round of skill comparisons, and he needs to know which fields to read from the analyzer's report in the skill-creator plugin (anthropics/claude-plugins-official).

That report is `analysis.json`, written by skill-creator's post-hoc analyzer to `<grading-dir>/analysis.json`. Its schema has six top-level keys:

- `comparison_summary`, an object naming the winner and the two skill paths
- `winner_strengths`, a list of strings
- `loser_weaknesses`, a list of strings
- `instruction_following`, an object with a score and issues for each side
- `improvement_suggestions`, an array of suggestion objects
- `transcript_insights`, an object with one execution pattern per side

Kofi's script can loop over the two lists and the array directly, and it reads named fields inside the three objects.